A computer science student has cloned the workshop folder and is about to open his coding assistant, but he is unsure what has to be in place first. For Agent Battle, Anthropic's Minecraft workshop on Claude Managed Agents, three environment variables are set in the same terminal:

```bash
export ANTHROPIC_API_KEY="sk-ant-..."
export PARTICIPANT="<your-unique-name>"
export MINECRAFT_EULA=accept
```

The key comes from console.anthropic.com under API Keys, and it is optional if his environment has OAuth or workload-identity SDK auth. `PARTICIPANT` must be a unique name. Setting `MINECRAFT_EULA=accept` means he has read https://www.minecraft.net/eula and agrees to it. Order matters: he exports them before launching Claude Code so that Claude Code inherits them.